**Q: I've been adding remote MCP servers to Claude Code with `--transport sse` because that's what I learned. Is that still the way to hook up something like Notion?**

Use HTTP instead. For remote Model Context Protocol (MCP) servers, HTTP is the recommended option in Claude Code, as it is the most widely supported transport for cloud-based services. The SSE (Server-Sent Events) transport is deprecated, and HTTP servers should be used where available.

```bash
# Basic syntax
claude mcp add --transport http <name> <url>

# Connect to Notion
claude mcp add --transport http notion https://mcp.notion.com/mcp
```

In the Notion command, `notion` is the server's name and `https://mcp.notion.com/mcp` is its URL.